An operations lead has agents running on several machines and cannot tell which credential each one picked up. She has been logging in to each host and inspecting environment variables by hand.

The TypeScript Claude Agent SDK reports this directly. The `SDKSystemMessage` init message includes `apiKeySource` (type `ApiKeySource`), which says where the API key for the session's requests came from.

```typescript
import { query } from "@anthropic-ai/claude-agent-sdk";

for await (const message of query({ prompt: "Hello", options: {} })) {
  if ("apiKeySource" in message) console.log(message.apiKeySource);
}
```

Claude Code reports one of four values:

- `ANTHROPIC_API_KEY`: the key in that environment variable.
- `apiKeyHelper`: the key returned by your `apiKeyHelper` command.
- `/login managed key`: the key Claude Code stored when you logged in with a Claude Console account.
- `none`: no API key, because the session authenticates another way, such as a claude.ai login, a bearer token or a cloud provider.